Claude reported that the quarterly report was done, but Yuki, an office coordinator, opened the folder she had in mind and found no new document. She's about to ask for the whole thing again. The task ran in Claude Cowork, where Claude works through steps such as reading files and creating documents, and two checks come first when output seems to be missing. One is access: Yuki should confirm that she granted Claude the appropriate file access permissions. The other is location: when Claude completed the task, it specified where the output went, so she should reread that and look there, since it may not be the folder she expected.